**How far does one entry reach in a Claude Managed Agents domain list: up to the parent site, sideways to related hosts, or only down? And does capitalization matter?**

Only down. On the `web_search` and `web_fetch` tools, a domain in `allowed_domains` or `blocked_domains` matches that host plus all of its subdomains. Listing `example.com` therefore takes in `docs.example.com`. Listing `docs.example.com` takes in neither its parent, `example.com`, nor a sibling such as `api.example.com`.

So choose the level deliberately: the bare domain for the entire site, or a subdomain for just that branch. Capitalization makes no difference, because hostnames are compared without regard to case; `Docs.Example.com` and `docs.example.com` match the same host.